# Finding Things in DualEntry from Claude: A Decision Guide

DualEntry's plugin is listed on the Claude marketplace at claude.com/marketplace/plugins/dualentry, where it is pitched as a way to "run your books without leaving the conversation." Searching DualEntry accounting data is one of its three stated jobs, alongside creating and managing that data. This guide sorts lookup questions by what the user already knows, going by the listed capabilities and tool names.

**When the transaction number is known.** The plugin can look up any transaction by number. The record tool named for that is `get_record_by_number`.

**When there is no number to hand.** The record tools also include `search_records`.

**When the question is about one record or its neighbors.** Two more record tools apply by name: `get_record_detail` and `get_related_records`.

**When the question is about a record's past.** Tracing audit trails, the record of how entries changed, is a listed capability, and `get_record_history` sits in the same record group.

**When the target is a customer, vendor or account.** These three can be fuzzy-matched, so an approximate match is possible where an exact one is not available. The tool list offers `search_entities` for entities.

**When the target is a company.** The plugin lists a separate tool, `list_companies`.

**When the lookup ends in a change.** Records and entities each have a save tool. For records it is `save_record`, which brings that group to six tools, and for entities it is `save_entity`.